A fifth-grade teacher has a stack of student answers from the last minutes of science class and needs a quick way to decide who is ready to move on. Lesson plans built with the `k12-lesson-plan-creation` skill, published in Anthropic's anthropics/k12-teacher-skills repository, come with a sorting scheme for these answers. The skill's science guidance has responses to the exit ticket, the single closing item of the lesson, sorted into three buckets: "Got it", "Almost there" and "Needs re-teaching". The criteria for the sort are written into the lesson plan in a `cards` block placed after the exit ticket. The teacher reads each response against those criteria and puts it in one of the three piles.